A chat-widget vendor wants `express` ready before its agent begins. The developer names it in the environment's `packages` field, which preinstalls software into the sandbox, chooses `limited` networking, and puts `registry.npmjs.org` in `allowed_hosts`. The API rejects the request with a 400 error.

In Claude Managed Agents (beta), listing the registry by hand does not satisfy the requirement. Any cloud environment that combines `limited` networking with `packages` has to set `allow_package_managers` to `true`, and the field is `false` by default. The working Python call is:

```python
environment = client.beta.environments.create(
    name="chat-widget",
    config={
        "type": "cloud",
        "packages": {"npm": ["express@4.18.0"]},
        "networking": {"type": "limited", "allow_package_managers": True},
    },
)
```

The flag opens Anthropic's full list of registries and code hosts, and a prompt injection in untrusted input could use them to copy files out.